**Q: I turned on Claude Code's built-in sandbox, so my MCP servers and hooks are contained now too, right?**

No. The sandboxed Bash tool built into Claude Code isolates Bash, PowerShell, and Monitor tool commands, along with their child processes. Built-in file tools, MCP servers, and hooks fall outside it and still run directly on your host.

What it offers is an easy start. Docker isn't needed, and setup is minimal on macOS and low on Linux and WSL2. It does not support native Windows. To restrict file tools, MCP servers, and hooks as well, put the whole Claude Code process inside the sandbox runtime, a container, or a virtual machine.